# Decision guide: one group or its members in the Claude Compliance API

A developer who holds a group's identifier has two Claude Compliance API endpoints that accept it. Both are GET requests, and both take the identifier in the URL path as `group_id`. The choice depends on what the developer wants to learn.

**When the question is about the group itself,** the operation is Get Compliance Group, which retrieves a single group:

```
GET /v1/compliance/groups/{group_id}
```

**When the question is who belongs to the group,** the operation is List Compliance Group Members, which lists the members of the identified group:

```
GET /v1/compliance/groups/{group_id}/members
```

The second path is the first one with `/members` appended. A request that stops at the identifier asks for the group, and a request that continues to `/members` asks for its membership. In each case `{group_id}` is a placeholder, to be replaced with the identifier of the group in question.

**When looking up response types,** two object names appear under Groups in the Claude Compliance API reference. One is `GroupRetrieveResponse`, under the heading Group Retrieve Response, and the other is `GroupListResponse`, under the heading Group List Response. The reference gives them an identical description, "Group information for compliance responses." Because that sentence is shared, the words `Retrieve` and `List` in the names are the quickest way to tell the two objects apart.